**Q: I'm new to Claude Code in VS Code. It asked whether I trust my folder before I'd even started. What happens if I say no?**

If you decline, the folder's settings and MCP servers are left unused. The prompt was added to the VS Code extension in Claude Code 2.1.323, and it appears before the first session in a folder you haven't trusted.

You'll likely notice another addition from that release once you start working: when a Bash or PowerShell command is running, its live output now appears in the extension's chat, under that command's card.